**Cutting reproduction time on support tickets**

To shorten the time a helpdesk spends reproducing a Zoom problem, a support ticket can carry the final diagnostic report produced by Zoom's Probe SDK. The report can then be set against a known-good baseline, grouped by browser and operating system cohort. The Zoom plugin for Claude, a partner-built entry in `anthropics/knowledge-work-plugins`, lists this workflow as the third scenario of its `probe-sdk` skill and titles it "Support/Triage Diagnostic Capture."